A sales lead at a sign-printing shop spends the first part of each day sorting follow-up tasks in the customer database. She asks whether any small company has handed that sorting to an AI.

One has, by its owner's account. Garrett French, owner of Driller Design Co. in Tulsa, Oklahoma, described his routine during the first leg of Anthropic's Claude SMB Tour. At 6:00 am every morning, he said, Claude looks through the company's CRM, gets all of the to-do list items and prioritizes them. It then sends an email stating what needs to be done that day and what the biggest priorities are. In his words, "We call it the daily briefing." Anthropic shared the quote when announcing new Claude for Small Business workflows.